Following a merger, Elena's company runs several Slack workspaces. She tracks the ones that appear in its Claude organization in a hand-edited spreadsheet that keeps going stale, and she would rather have a small Go program produce the list.

The Anthropic Go SDK provides this through `List` on the beta `ClaudeTag.SlackWorkspaces` service. The method takes a context and a params struct, with no workspace ID:

```go
page, err := client.Beta.Organization.ClaudeTag.SlackWorkspaces.List(
	ctx, anthropic.BetaOrganizationClaudeTagSlackWorkspaceListParams{},
)
```

The request is GET /v1/organizations/claude_tag/slack_workspaces. The return type is `*pagination.PageCursor[anthropic.BetaClaudeTagSlackWorkspace]`, a cursor-paginated page rather than a plain slice, so Elena's program treats the result as a page of workspaces. The element type, `anthropic.BetaClaudeTagSlackWorkspace`, is the one that the service's `Get` and `Update` methods return a pointer to.